**Text delta and input JSON delta in Claude API streaming**

The text delta and the input JSON delta are the two types of content block delta that the evaluation set of the Claude Cookbook RAG guide (July 2, 2024) lists for Claude API streaming. A content block delta is an incremental update to a block of the streamed response. A text delta holds a text string. An input JSON delta has a `partial_json` field, which contains part of the JSON object that serves as a tool's input; it is a fragment of that object and not the entire thing.